**Packaging question from someone who has used the Files API a lot: how should a custom skill for Claude Managed Agents be laid out, and do I reuse my file upload code?**

Lay it out as a directory with a `SKILL.md` file, plus whatever supporting files the skill needs. You can send that directory in either of two forms: a single zip archive, or the individual files.

Your Files API code isn't part of this. Skill bundles upload directly to the Skills API through its Create Skill operation, and that call returns the `skill_*` ID that you later attach to an agent. Claude Managed Agents is in beta. Amazon Bedrock is the exception to this upload path, because agents there get skills from folders and the Skills API isn't used.